**Why did the same tool run twice in one turn?**

A repeated tool run inside a single Claude turn can come from error handling. Suppose the application tried to continue a paused turn, the request failed, and the code resent it. That second attempt is able to execute server tools again, so it is not free of side effects. It also adds a charge whenever the Claude API serves it. Both behaviors apply to retries in Resumable Messages, the beta feature that spreads one assistant turn across several requests using a resumption token.